**Finding out whether an MCP server supports tasks**

A client that wants to know whether a Model Context Protocol server supports tasks, the durable handles it can poll for a deferred result, looks for this shape from the server:

```json
"result": {"capabilities": {"extensions": {"io.modelcontextprotocol/tasks": {}}}}
```

The server sends that declaration in response to `server/discover`, according to SEP-2663 (created 2026-04-27), the proposal that defines the MCP Tasks extension. Changes after the proposal was finalized are reflected only in the current MCP specification and its changelog.